The access level is the last part of a Zoom Granular OAuth scope. The scopes architecture guide in the partner-built Zoom plugin for Claude describes three values for it. `user` covers the user's own data, as in `meeting:read:meeting:user`. `admin` covers account-wide access, as in `meeting:write:meeting:admin`. `account` covers account settings, as in `account:read:settings:account`.